**Can kane-pr-evidence fill in the testing part of my PR description even if I haven't run any tests in this session?**

No. In the Kane CLI Agent Tests plugin from the Claude marketplace, the `kane-pr-evidence` skill has two conditions, and both have to be met. First, the user must ask what was tested, or ask for the testing section of a pull request description. Second, tests must have been run in the same session. When both hold, the skill writes a short "Tested" section that includes the acceptance criteria. A session in which no tests were run is outside the skill's intended use.